Two jobs sit beneath each Claude API call made with the Anthropic Ruby SDK: sending the HTTP request and pooling connections. For the first, the SDK draws on Ruby's own standard library, where the transport is `net/http`. For the second, it uses a gem, and that gem is named `connection_pool`.